**Q: I've rated my three pieces in Claude Academy's "Your Work Through the Lens" exercise. Am I done?**

Two steps remain. In this exercise from the Creative Value Lens lesson of the AI Fluency for Creative Work course, rating your pieces on Expression, Connection, and Distinctiveness is the first part. Next, hunt for one mismatch between what you value and what your audience or market values. Then rehearse one trade-off, a case where pushing one of the three dimensions harder would cost another. For instance, you could consider whether making a piece more unlike any other work (Distinctiveness) would weaken the relationship it facilitates (Connection).